**`$.ui.place` row limit**

`$.ui.place` is a mods API method in Claude Code that gives a mod rows in a conversation, each with an `id`. One mod can have 500 such rows in a conversation at one time. At the limit, a call with a new `id` resolves to this object:

```js
{ isPlaced: false, reason: 'a plugin holds at most 500 placed rows' }
```